A small accounting-software team runs its agent server with Docker Compose on a Linux machine. The team has generated a key for signing agent tokens in a directory named `agent-identity`, and the container needs to read it.

For agent identity on self-hosted Claude Managed Agents, the Docker Compose steps are these:

1. If the archive has a `compose` directory, move the key's directory into it with `mv agent-identity compose/agent-identity`.
2. In `docker-compose.yml`, delete the `volumes: *server_mounts` line of the `cma-server` service and uncomment the `volumes:` block below it.
3. Copy any changes you made to the `x-server-mounts` list into that block, because `cma-server` no longer reads the list.
4. In the directory that holds `agent-identity`, run `sudo chown -R root:root agent-identity`.

The ownership change is skipped on Docker Desktop for macOS and on rootless Docker.